**Our ops dashboard has a "change tools now" button for Managed Agents sessions. What should it do when the session is busy?**

It has to interrupt the session first, or wait for it to go `idle` by itself. Claude Managed Agents lets `sessions.update()` change `agent.tools` or `agent.mcp_servers` only on an `idle` session, meaning one where the agent has stopped and awaits input. A session whose status is `running` needs an interrupt before the change.

Consider warning the operator before interrupting if the session uses async tools. In that setup, `running` can mean that the agent is doing nothing except waiting for a call, and the interrupt ends that work. After the session is `idle`, send complete arrays, because the update replaces them in full.